LSP (language server protocol) integrations, which give Claude Code symbol-level navigation like an IDE's "go to definition," were deployed org-wide by one enterprise software company before it rolled out Claude Code. Anthropic, which worked with the company, reported the case without naming it in its May 14, 2026 article on large codebases. The company's specific purpose was to make C and C++ navigation reliable at scale.